# Choosing How `ant` Authenticates: A Decision Guide

`ant` is Anthropic's command-line tool for the Claude API. The right way to give it credentials depends on where it runs and which platform serves the requests.

**You want the quickest start.** Export an API key as `ANTHROPIC_API_KEY`, and `ant` will use it.

**You are developing on your own machine and would rather not manage a static key.** Run `ant auth login`. A browser opens, the sign-in is exchanged for a short-lived token, and the result is saved as an OAuth profile that later commands reuse.

**You are signed in to a remote host that has no browser.** Add `--no-browser`:

```sh
ant auth login --no-browser
```

The command prints the authorize URL, and you paste the code back into the terminal.

**The job runs unattended.** CI pipelines, servers and containers should use Workload Identity Federation. Interactive login is intended for development on a personal machine, not for these workloads.

**Requests go through Claude Platform on AWS.** With `ant` 1.42.0 or later (`ant apply` needs a newer release), set `AWS_REGION` and `ANTHROPIC_AWS_WORKSPACE_ID`, or pass `--aws-region` and `--aws-workspace-id`. All commands, including `ant apply`, are then sent to the AWS gateway and signed with SigV4, using whatever the AWS default credential chain turns up: `AWS_PROFILE`, SSO, environment keys or a role.

**Requests go through Claude Models on Google Cloud (Anthropic managed).** Set `ANTHROPIC_GOOGLE_CLOUD_PROJECT` together with `ANTHROPIC_GOOGLE_CLOUD_WORKSPACE_ID`, or use the flags `--google-cloud-project` and `--google-cloud-workspace-id`. `ant auth login` plays no part on this platform, and other credentials in your environment may take precedence over these settings.